**jq recipes for a saved Security posture response**

Each recipe reads `posture.json`, a response from the Compliance API's Security posture endpoint. The outputs described come from Anthropic's abridged four-control example, returned to a key holding `read:compliance_org_data` and `read:compliance_user_data`.

*Extract one control.* The endpoint offers no per-control or summary subresource, so selection happens locally. One file holds everything, because the response has no pages, and `controls` is never an empty array.

```bash
jq '.controls[] | select(.id == "directory_sync_enabled")' posture.json
```

*List passing ratings with their reasons.*

```bash
jq -r '.controls[] | select(.rating == "passed") | "\(.id) \(.status)"' posture.json
```

This prints `sso_enabled passed` and `directory_sync_enabled failed_check_accepted_risk`. The second control shows "Off" against a desired "On" and carries an attestation whose `state` is `in_force`. Both share a rating, and `status`, the reason for the result, tells them apart.

*List the remaining controls.*

```bash
jq -c '.controls[] | select(.rating != "passed") | {id, status, rating}' posture.json
```

Two entries appear. `allowed_invite_domains` has `descriptive` as both status and rating, with `desired_state` set to `null`. `oauth_conditional_access` has `not_attested` for both, and its `setting_name` and `current_value` are `null`.

*Show who attested.*

```bash
jq -c '.controls[] | select(.attestation != null) | .attestation.attested_by' posture.json
```

The first line is `{"type":"user_actor","user_id":"user_01WxYzAbCdEfGhJkMnPqRsTu"}`. Drop `.attested_by` from the filter to see the sibling fields `state`, `attested_at`, and `comment` as well.